A product lead at a logistics startup has a list of chores her engineers never reach: an old codebase that needs moving, a pile of unfixed bugs and two features that slip every quarter. She wants to know whether any tool is built for exactly that kind of leftover work.

Devin is aimed at it. Cognition built Devin, its autonomous AI software engineer, in early 2024, when the basic mechanics of an agent barely held together. Devin takes on codebase migrations, bug backlogs and features that keep slipping. Cognition's customers range from high-growth startups to Fortune 500 companies, so the bar is high: code written by Devin has to be reliable and production-ready, because a small bug introduced quietly can cause real problems downstream.